**One of my approved users wants to change their Discord username. My understanding is that the Claude Code Discord plugin tracks people by a number, so nothing breaks. Correct?**

Correct. The plugin's allowlist stores snowflakes, which are Discord's permanent numeric user IDs, such as `184695080709324800`. Usernames can change, but snowflakes cannot, so the entry still points to the same person after a rename.

When you approve someone through pairing (the default flow, where an unknown sender receives a code that you approve), the ID is captured automatically. To manage the list by hand, pass the snowflake to these commands:

```
/discord:access allow 184695080709324800
/discord:access remove 184695080709324800
```

The first adds the user directly, and the second takes them off the allowlist.